**`references/ela.md` in `k12-lesson-plan-creation`**

The file `plugin/skills/k12-lesson-plan-creation/references/ela.md` belongs to the GitHub repository anthropics/k12-teacher-skills and is titled "ELA — lesson pedagogy". It holds the teaching guidance for English language arts (ELA) lessons. The `k12-lesson-plan-creation` skill loads it when the subject of a lesson is ELA. That skill is one of four agent skills included with Claude for Teachers, and it builds classroom-ready, standards-aligned lesson plans.